**I'm new to the Claude Tag API. If I already know the ID of one domain rule, how do I look at just that one?**

Use Get Bundle Domain, one of the beta organization endpoints of the Claude API. A Bundle Domain is a rule on a Claude Tag Bundle that allows or blocks requests to hosts, and this call retrieves a single one:

```
GET /v1/organizations/claude_tag/bundles/{bundle_id}/domains/{domain_id}
```

Two identifiers go in the path: `{bundle_id}` for the Bundle and `{domain_id}` for the Bundle Domain. The same path without `/{domain_id}` is List Bundle Domains, which lists the hosts that the Bundle allows or blocks.